**Do my subagent references need reformatting when I convert a `coordinator` agent to `multiagent_20261001` in Claude Managed Agents?**

The entries keep their current form. Put them in `subagents.predefined_agents`, set `type` to `"multiagent_20261001"`, and send the complete `multiagent` block in one agent update:

```json
{
  "multiagent": {
    "type": "multiagent_20261001",
    "subagents": {
      "type": "enabled",
      "predefined_agents": [
        { "type": "agent", "id": "agent_01J8XkN5uT3vHpLqRfWdY2" }
      ]
    }
  }
}
```

This update replaces the whole block, so list every agent that should remain callable. If the agent has an advisor model, add `advisor` to the same block, or it ends up disabled. The example omits `workflows` and `subagents.inline_agents`, which leaves both enabled by default. Multiagent orchestration is in beta, and Amazon Bedrock doesn't offer the `multiagent_20261001` type.